Adopting Enterprise Frontier Safeguards (EFS), Anthropic's beta Zero Data Retention offering for eligible organizations, puts review work on the customer's staff. Anthropic Human Review is always off, while Anthropic's automated safety monitoring still checks for problems. When the monitoring flags something, Anthropic sends it to the organization, whose people take it in, investigate, and respond. The flagged items that arrive this way are called Safety Cases.